Announcing a roadmap change can follow a five-step order: acknowledge the change, explain the reason, show the tradeoff, show the new plan, and acknowledge impact. The opening step is direct about what changes and why. The reason is the new information behind the decision, the tradeoff is whatever was deprioritized or is slipping, and the plan is the updated roadmap with the changes reflected. Impact covers who is affected and in what way. Anthropic's product-management plugin sets out this sequence in its roadmap-update skill.